A `null` value in `role_ids` has a specific meaning in the `anthropic_beta_rbac_groups` data source of the Anthropic Terraform provider (public beta). The attribute normally lists the RBAC (role-based access control) Role IDs attached to a group, and `null` indicates that role data was temporarily unavailable. It does not show that the group lacks roles. A retry is needed to distinguish this case from an empty list.